Console Admin API keys belong to the Claude Console organization rather than to any person, and each one is a secret that gets stored. They are one of two credentials for managing the whole organization, the other being a token with the `org:admin` scope. The key is the right fit in two situations: when an automated job has no identity provider, and when a tool will take a key and nothing else.